Hostinger and InVideo are both tagged Creative content in the "Powered by Claude" directory, Anthropic's curated list of businesses that use Claude. Hostinger is a web hosting provider, and its services include the AI-powered Hostinger Horizons. InVideo is an AI-powered video creation platform; its listing says it helps users create professional videos quickly through AI-driven editing, templates and automated workflows.